Fixture lists for an amateur football league are generated by Claude and inserted straight into a database. The developer removed all error handling around the parser long ago, reasoning that the API holds every reply to the required shape.

That shortcut needs another look before the move to Claude Opus 5.6 or Claude Sonnet 5.6. Structured outputs, which hold a response to a schema, and strict tools, which do the same for tool calls, can stop with `schema_enforcement_failed` on both models. It is one of the changes that Opus 5.6 brings over Claude Opus 5.5, and it applies to Sonnet 5.6 as well.

The league's importer should look at how each response stopped before parsing it. When the value is `schema_enforcement_failed`, the importer skips the database write and sends the job down a failure path. The same check belongs wherever the app uses strict tools.